**New to MCP here. My server needs to hand a small image to the client. Do I have to wait for the File Uploads Working Group to finish?**

You don't. Sending small files from server to client is already covered in the Model Context Protocol (MCP) by Resources and `BlobResourceContents`, and for exactly that reason the File Uploads Working Group lists it as out of scope. The group mainly deals with the opposite direction, where a user picks a file and the host passes its content to a server. The only server-to-client cases it takes on, as a secondary goal, are files that a tool returns which are too large for a JSON-RPC message or which need authorization to fetch.